A QA engineer runs his test suite through Claude Code dozens of times per session. He wants an automation that reacts to the test command only, not to every shell command. A colleague wants a similar filter for tools that come from a connected memory server.

Both needs are met by matchers, the patterns that filter which tools trigger a Claude Code hook. An argument pattern such as "Bash(npm test*)" matches specific command arguments:

```json
{
  "hooks": {
    "PermissionRequest": [
      {
        "matcher": "Bash(npm test*)",
        "hooks": [
          {
            "type": "command",
            "command": "/path/to/validate-test-command.sh"
          }
        ]
      }
    ]
  }
}
```

This PermissionRequest hook, which fires when a permission dialog would normally appear, triggers for any Bash command starting with `npm test`. For Model Context Protocol (MCP) tools, patterns follow the format "mcp__memory__.*".